**What the `Citations` field on a response `TextBlock` holds (Go)**

Each `anthropic.TextBlock` in a Claude API response, as modeled by the Anthropic Go SDK, has a `Citations` field. When Claude answers from `search_result` blocks, meaning text the developer retrieved and passed in, `Citations` is where the cited text is returned. The field belongs to the individual text block, so code reads it while looping over `response.Content`:

```go
for _, block := range response.Content {
    switch variant := block.AsAny().(type) {
    case anthropic.TextBlock:
        fmt.Println(variant.Text)
        fmt.Println(variant.Citations)
    }
}
```

On the request side, citations are enabled with `anthropic.CitationsConfigParam{Enabled: anthropic.Bool(true)}` on the search result.